Lena gave her Claude Agent SDK application the address of her lab's collector and nothing else, ran a data-cleaning task, and expected numbers to appear. She also wants spending counters only, not a record of every step.

Exporting OpenTelemetry data from the Agent SDK takes two things: set `CLAUDE_CODE_ENABLE_TELEMETRY=1`, and choose at least one exporter. The Claude Code CLI that the SDK runs offers three independent signals, namely metrics, log events, and traces. Each has its own enable switch and exporter, so she can turn on only what she needs. The variables are `OTEL_METRICS_EXPORTER`, `OTEL_LOGS_EXPORTER`, and `OTEL_TRACES_EXPORTER`. Traces are in beta and also require `CLAUDE_CODE_ENHANCED_TELEMETRY_BETA=1`.

For counters alone, Lena sets:

```bash
export CLAUDE_CODE_ENABLE_TELEMETRY=1
export OTEL_METRICS_EXPORTER=otlp
export OTEL_EXPORTER_OTLP_PROTOCOL=http/protobuf
export OTEL_EXPORTER_OTLP_ENDPOINT=https://collector.example.com:4318
```